**We run Claude Code inside our dev environment product. Can we call the feature "Claude Code Workspaces" and put the logo on our site?**

You can't use that name, and the logo needs permission. What you may do is state accurately, in plain text, that your product has Claude Code preinstalled or runs Claude Code. The Claude Code and Anthropic names and logos can't become part of your product, feature, or company name, and they can't appear in your own logo. You also can't use them in a way that suggests Anthropic built your product, endorses it, or is partnered with it. Any other use of Anthropic's names or logos is governed by Anthropic's Trademark Guidelines and requires Anthropic's written permission.